**Splitting token usage into batch, flex, priority and standard traffic**

An organization can see how many tokens were served at each of six tiers: `standard`, `priority`, `priority_on_demand`, `flex`, `flex_discount` and `batch`. Some usage, code execution for example, has no tier and is reported with a null. The Claude API produces this breakdown through `GET /v1/organizations/analytics/usage` when the request includes `group_by[]=service_tier`, and each row states its tier in `group.service_tier`. Leave that grouping out and the field is not populated. This endpoint is in beta, and a request from an organization with HIPAA readiness enabled returns a 400 error.